**`ant` CLI: which commands cover WIF admin?**

Three command groups cover Workload Identity Federation (WIF) administration on Claude Platform, and each mirrors a Python SDK accessor:

| Resource | `ant` CLI | Python SDK |
| --- | --- | --- |
| Service accounts | `ant organization:service-accounts` | `client.organization.service_accounts` |
| Issuers | `ant organization:federation:issuers` | `client.organization.federation.issuers` |
| Rules | `ant organization:federation:rules` | `client.organization.federation.rules` |

Service accounts are the non-human identities that federated tokens act as, issuers are registered OIDC providers, and rules bind an issuer to a service account. The CLI spells `service-accounts` with a hyphen and places it outside `federation`. It sends the `org:admin` access token from `ANTHROPIC_AUTH_TOKEN`, or performs the federation exchange itself in an automated workload.